`created_at` and `updated_at` are the two timestamps on a Claude API memory object (beta), both strings in RFC 3339 format, such as `2019-12-27T18:11:19.117Z`. `created_at` records when the memory was created, and `updated_at` records when it was last changed. The author of that last change is found elsewhere: look at `created_by` on the memory version that the memory's `memory_version_id` field references.